The **emailed sign-in link** is how people get into a Claude for Government tenant before single sign-on is connected. It is a single-use link that the sign-in page emails on request. During this period access is limited: only tenant administrators and Primary Owners can sign in, and other members of the agency cannot until single sign-on to the identity provider has been connected.